**Pilot plan: two weeks with risk detection**

*Goal:* trial risk detection, the session review feature of self-hosted Claude Managed Agents, on two of our agents.

*Entry gate 1, server setup.* The pilot can't go ahead if the server uses our own authorization service, is set up for several tenants, or is set to reject calls with no workspace, because the feature isn't available there. We also read the value of `inference.provider`. With `gateway`, the **Risk detection** page still shows up, so seeing it proves nothing: every check would fail immediately.

*Entry gate 2, provider.*

- Claude API or Amazon Bedrock: supported.
- Claude Models on Google Cloud (Google managed): supported, and `publishers/anthropic/models/claude-haiku-5-5:structured_outputs` has to be allowed in the `constraints/vertexai.allowedPartnerModelFeatures` organization policy.
- Microsoft Foundry: supported, with the model ID mapped when the deployment is named differently from it.

*Scope.* An administrator selects the two agents, and other agents aren't covered. Sessions older than 28 days fall outside the review, very large sessions are skipped, and the spend limit is $2,000 USD a day at list prices.

*Schedule.* The first check begins as soon as the administrator turns the feature on, and daily checks follow, one at a time. The default hour is 6:00 AM UTC. Our team works in Chicago, so we set `console.timezone` (default `UTC`, variable `CMA_CONSOLE__TIMEZONE`) to the IANA zone `America/Chicago` and apply the change. Times in risk detection emails follow that zone too.

*Roles.* People with the `admin`, `developer` or `user` role can all run a check. The cost figures for the final report must come from an `admin`, the only role that sees what a check cost.